**So with sec-default on, our managed CLAUDE.md is guaranteed to reach the model in Claude Code, correct?**

No. The sec-default mod prevents rewording, not disabling. It continues `prompt.section`, `prompt.context`, `prompt.attachment`, `skill.prompt` and `attribution.text` past the user tier, so at those events a person's plugin cannot reword managed CLAUDE.md, rules, policy skills or what the engine injects beside them. A person's plugins keep `prompt.submit` and its additive context.

The variables that turn off CLAUDE.md loading are not covered. A person's plugin or settings can set `CLAUDE_CODE_DISABLE_CLAUDE_MDS` or `CLAUDE_CODE_SAFE_MODE`, and their settings alone can set `CLAUDE_CODE_SIMPLE`. Then no CLAUDE.md loads, the managed one included.